**Need a toolset for an agent that only edits code: `auto` permissions, no web. What does that object look like in C#?**

For Claude Managed Agents (beta), build a `BetaManagedAgentsAgentToolset20260401Params`. The permission policy goes in `DefaultConfig`, and each of the two web tools gets its own entry in `Configs`:

```csharp
using Anthropic.Models.Beta.Agents;

var toolset = new BetaManagedAgentsAgentToolset20260401Params
{
    DefaultConfig = new() { PermissionPolicy = new BetaManagedAgentsAutoPolicy() },
    Configs =
    [
        new BetaManagedAgentsWebFetchToolConfigParams { Enabled = false },
        new BetaManagedAgentsWebSearchToolConfigParams { Enabled = false },
    ],
};
```

Pass it as `Tools = [toolset]` to `client.Beta.Agents.Create`. Turn web fetch and web search on only for a job that needs the web. Under the `auto` policy a tool call can pause for your approval, and the loop that reads the session's streamed events has to answer it.